**Design note: adding web search to a Claude agent that already has a shell**

Our agent uses the Claude Messages API with a client-side shell tool, which our application executes on the user's machine. We plan to add `web_search_20260209`. This change affects both architecture and cost.

**A second computer appears.** Web search and web fetch enable code execution automatically. Code execution runs in Anthropic's sandboxed container, while the shell stays in the environment we control. This arrangement is a multicomputer environment: a file or variable created on one side does not exist on the other. With any model that supports code execution, such as `claude-opus-5-6`, Claude can at times pick the wrong tool or assume that state is shared.

**The system prompt must draw the line.** Instructions that separate the environments matter especially in this setup. Ours will state four points:

- Nothing persists from one execution environment to another, whether variables, files or state.
- `code_execution` handles general-purpose computation in Anthropic's sandbox.
- Client tools such as bash are the route to the user's local system, files and data.
- To move a result across, Claude should write the output explicitly into the next tool call.

**Sandbox use adds no execution charge.** With `web_search_20260209` or `web_fetch_20260209` (or a later version of either) in a request, code execution calls cost nothing beyond normal input and output tokens. A request that includes the code execution tool without one of these web tools is billed by execution time instead.